The network on a ferry operator's development machine is down when an engineer must rank ideas for shortening the wait in the passenger-information bot, which calls the Claude API. For one idea, the live documentation page will not load, and no stored reference covers it either. His manager still wants numbers for a slide. In that position the change gets no figures: no price, no limit and no seconds saved. The engineer reports that the fetch failed and ranks the change by relative size only, as largest, medium or small. That keeps an estimate from looking like a measurement. Figures can follow later from their proper origins, with price and limits from the lever's live page, dollar amounts from the live pricing page, and seconds from an approved timed run.